**Is the Compliance API Security posture response a complete record of attestations? I'd like to use it as our only source for attestation coverage.**

It is incomplete by design: the response shows some attestations and leaves others out, so a `null` `attestation` is no evidence that nobody attested. Failed (`control_failed`) attestations are never shown, nor are Completed attestations on automatic controls, nor any attestation on an information-only control. An accepted risk is also `null` while the automatic check passes on the accepted value.

As a result, every attestation that you do see on an automatic control is an accepted risk. Bring in the Activity Feed for coverage, since it also records attestations of the kinds that this response omits.